**Backfilling a warehouse: I want all of 2025 plus this year's Claude usage, ideally one request per quarter. Feasible?**

Neither part is, with the Usage and Cost Analytics API (beta). `starting_at` has to be on or after January 1, 2026, and also within the last 456 days, so a range can't start in 2025. A single request spans at most 31 days, so plan on monthly calls instead of quarterly ones.

If you omit `ending_at`, it defaults to 31 days after `starting_at` or the current time, whichever is earlier. You can't omit it when `time_bucket_width` is set. One exception to check: a request that groups by claude.ai project or project tag has its own limits on the range, the time bucket and `ending_at`.